Planned production time, in the Claude for Manufacturing onboarding interview, is scheduled shift hours minus whatever the plant excludes, such as planned maintenance windows, breaks or scheduled changeovers. It serves as the denominator of OEE (overall equipment effectiveness) availability. The plugin's `time-config.md` file notes that the definition consequently decides whether an availability figure, 62% in its example, is a maintenance problem or a definitional artifact.